`invoked_by` is an input field of the Claude Code `PreSkillShellCommand` hook (v2.1.332 or later), the event that fires before a shell command run by a loading skill or command. It takes three values. `"user"` means you typed the skill's name or an Agent SDK app sent it. `"claude"` means that Claude, or a session-scoped scheduled task, invoked the skill. `"other"` covers every remaining case, for example a subagent that preloads the skill.